**Q: If I use AI Agents for GoHighLevel and later add another MakeBox plugin for GoHighLevel, one MakeBox plan covers both, right?**

Yes, according to the AI Agents for GoHighLevel listing in the Claude plugin marketplace. It states: "One MakeBox plan covers all the tools and all MakeBox plugins for GoHighLevel." The tools in question are the MakeBox tools for GoHighLevel, which the listing puts at more than 700 actions for contacts, conversations, calendars, deals, workflows, invoices, emails, social posts and more. So the single plan is described as covering both the full tool set and every MakeBox plugin for GoHighLevel, including this one.